# Questions about cross-app panes in Claude Code mods

A Claude Code mod draws interface elements by returning a tree from a `ui.render` hook for a render site, an extension point in the interface. These questions come up when one tree has to work in several apps.

**Will a `Pane` show up for VS Code users?**
Yes. Terminal, Desktop and VS Code all render it.

**What else works in all three?**
`AbovePrompt`, `Spinner`, `AskUserQuestion`, the message sites `UserMessage` and `AssistantMessage`, and the tool sites `ToolUse`, `ToolResult` and `ToolGroup`. `CommandOutput` does too, provided the VS Code extension is v2.1.333 or later. `AbovePromptList`, which is the stack of `AbovePrompt` rows, covers all three from Claude Code v2.1.323.

**How wide should the tree be?**
Use `e.props.bodyColumns`, for a `Pane` and for the band alike.

**How do I tell where the pane sits?**
Read `e.props.placement`. The value `'dock'` means beside the transcript, and `'inline'` means above the prompt.

**Does `bodyRows` mean the same thing in both placements?**
No. For a docked pane, `e.props.scroll.bodyRows` is how many rows your tree has. For an inline pane, `bodyRows` is a ceiling: the pane grows along with the tree and stops at that number.

**Can I change the inline ceiling?**
You can ask for a different one through the `rows` field of `$.ui.open`.

**What happens if my tree is too tall?**
It scrolls as a whole once it exceeds the pane's height.